**Can I stay on `client.messages.create` in Anthropic's Python SDK and just add an argument for the interleaving beta?**

Switch to the beta client, `client.beta.messages.create`, and name the header in `betas`. This applies to manual extended thinking, which needs `interleaved-thinking-2025-05-14` before Claude thinks between tool calls:

```python
import anthropic

client = anthropic.Anthropic()

database_tool = {
    "name": "database_query",
    "description": "Query the product database.",
    "input_schema": {
        "type": "object",
        "properties": {
            "query": {"type": "string", "description": "The database query."}
        },
        "required": ["query"],
    },
}

response = client.beta.messages.create(
    model="claude-sonnet-4-6",
    max_tokens=16000,
    thinking={"type": "enabled", "budget_tokens": 10000},
    tools=[database_tool],
    messages=[{"role": "user", "content": "How many units of product A are listed?"}],
    betas=["interleaved-thinking-2025-05-14"],
)
```

The header is deprecated on Claude Sonnet 4.6, the model used here. It also works on Claude Opus 4.5, Claude Sonnet 4.5 and Claude Haiku 4.5. Adaptive thinking interleaves automatically and needs no header.